Choosing an effort level and a speed at the moment an agent is created means passing an object where a bare model name could otherwise go. For instance, `{"id": "claude-opus-5-5", "effort": "high", "speed": "standard"}` selects `claude-opus-5-5` with high effort and standard speed. That object is the configuration form of the `model` body parameter on Create Agent, the `POST /v1/agents` endpoint of the Claude API. As part of the Managed Agents beta, the call needs `anthropic-beta: managed-agents-2026-04-01`.